`model_context_window_exceeded` is a stop reason on the Claude API, introduced on September 29, 2025. A stop reason is the value that reports why a response ended. This one has a practical benefit for developers: it allows a request to ask for the maximum possible tokens without first calculating the size of the input.